An application that runs tools needs each tool input in complete form, and a streamed Claude API response arrives in increments called deltas. Gluing the deltas together by hand is unnecessary in C#, because the SDK does the assembly. The same holds for the response content, the stop reason and the usage. All four come from the final `Message`:

```csharp
var aggregator = new MessageContentAggregator();
await foreach (RawMessageStreamEvent streamEvent in client.Messages.CreateStreaming(parameters).CollectAsync(aggregator))
{
    // react to events here without accumulating them
}
Message message = aggregator.Message();
```